**Which lifecycle changes are safe on an EFS bucket?** *Our standard S3 module turns on Object Lock and archives old objects, and I'd like to apply it everywhere.*

Keep that module away from this bucket. For a customer-owned Amazon S3 bucket used with Enterprise Frontier Safeguards (EFS, in beta), change the lifecycle rules only by setting `ReviewExpiryDays`. Both things your module does are ruled out: don't turn on S3 Object Lock, and don't add a lifecycle rule that archives or expires objects. Either change on its own makes the bucket fail **Test setup** and also Anthropic's daily check, which runs once a day on every bucket that a workspace uses or that shows as **Draining**.